**How the Claude API checks a federated JWT's `aud` claim**

By default, a JWT evaluated by a Claude API federation rule needs an `aud` claim equal to the audience that Anthropic expects for its issuer, even though the rule says nothing about audiences. To require a different value, override that default with a string of 1024 characters or fewer. The token's `aud` then has to equal that string exactly, or contain it as one element if `aud` is an array. The override is the `audience` field within the rule's `match` object.